Controlling which users belong to a workspace in the Claude API involves two paths in the beta Organization endpoints. On `/v1/organizations/workspaces/{workspace_id}/members`, a `GET` is List Workspace Members and a `POST` is Create Workspace Member. On `/v1/organizations/workspaces/{workspace_id}/members/{user_id}`, a `GET` is Get Workspace Member, a `POST` is Update Workspace Member, and a `DELETE` is Delete Workspace Member.